**When the accused party hosts user content**

If a copyright complaint targets a service provider over material its users posted, the question is whether a statutory protection applies. The provider needs a repeat-infringer policy, a designated agent and a notice-and-takedown procedure, and it must remove material expeditiously on valid notice. It must also lack actual or red-flag knowledge and draw no financial benefit attributable to infringement it could control. The provider's own direct infringement stays outside the protection. This is the DMCA safe harbor of 17 U.S.C. § 512(c), which Anthropic's `/ip-legal:infringement-triage` skill (claude-for-legal repository) has Claude flag in copyright mode.